"Autonomous, closed-loop discovery" is the aim of infrastructure that one company says it is building by bringing Anthropic's frontier reasoning models into its lab workflows. The stated purpose is to let its scientists design, execute and iterate faster and deliver more breakthroughs for patients. The same testimonial on Anthropic's life sciences page credits Claude with helping to reshape day-to-day scientific research and lay the foundation for the autonomous labs of the future. It comes from Genentech.